A senior associate reviewing a draft appellate argument found it running long. Nearly every case citation was followed by a parenthetical, the short bracketed note after a citation that explains what the case held, and many of them only repeated what the sentence before had already said.

The brief-section-drafter skill, part of the litigation-legal plugin in Anthropic's claude-for-legal repository, sets a test for these notes when Claude writes an argument section: "Parentheticals earn their space." A parenthetical stays only if it adds something the citation alone does not convey, and one that adds nothing is cut. For the associate's draft, that means going citation by citation, keeping notes that supply information the reader would otherwise lack and removing those that restate the obvious. The citations themselves remain, each with its pincite.